A customer service manager learns that a late job will hit a customer's delivery. She would like that noted in the day's saved plant record, and she wonders what else Claude may adjust before saving it.

The morning-plant-pulse skill in Anthropic's Claude for Manufacturing plugin allows exactly one addition. Its compute engine, `pulse_compute.py`, writes `day_records.json`, one record per production day that the exports cover, and the skill tells Claude to store those records as they are. Where Claude traced commitment impact, it adds that to the day's `exceptions` and changes nothing else. The tracing falls to Claude when the engine leaves `commitment_impact` null, and it runs through `sales_order`. When `so_link` is false, Claude is told to say once, with the count, "commitment impact not traceable: no work order to sales order link in the ERP".